`anthropic.BetaManagedAgentsAgentToolsetDefaultConfigParamsPermissionPolicyUnion` is the Go SDK union through which a Claude Managed Agents toolset gets its permission policy. It is assigned to `PermissionPolicy` inside the toolset's `DefaultConfig`. Filling `OfAuto` with a pointer to the empty `anthropic.BetaManagedAgentsAutoPolicyParam{}` picks `auto`, which requires Go SDK 1.72.0 or later and lets a tool call pause for approval.

```go
DefaultConfig: anthropic.BetaManagedAgentsAgentToolsetDefaultConfigParams{
    PermissionPolicy: anthropic.BetaManagedAgentsAgentToolsetDefaultConfigParamsPermissionPolicyUnion{
        OfAuto: &anthropic.BetaManagedAgentsAutoPolicyParam{},
    },
},
```